# One Credential from Creation to Deletion in the Claude Tag API

Five HTTP requests cover the whole life of a credential in a Claude Tag Bundle. A credential pairs a secret with the hosts that should get it, and a Bundle can hold several of them. The Claude Tag API is a beta that only Claude Enterprise organizations can use, and its beta header value is `experimental-claude-tag-2026-10-21`.

All five requests share one root, into which you substitute the Bundle's ID:

```
https://api.anthropic.com/v1/organizations/claude_tag/bundles/{bundle_id}
```

Each request has to carry an Enterprise Admin API key together with the Claude Tag API headers.

**Creation.** Sending `POST /credentials` adds the credential, and the response is the new credential. The body's `auth` object picks one of four types through `auth.type`: `bearer`, `basic`, `gcp_service_account_key` or `oauth2_jwt_bearer`. The fields of the chosen type sit next to `type` inside `auth`. These four are the types that the API can add, update and delete.

**Reading.** Two requests read without changing anything. `GET /credentials` answers with the Bundle's credentials as a paginated list, so a client should be ready to fetch more than one page. `GET /credentials/{credential_id}` answers with a single credential.

**Change.** An update is also a `POST`, this time aimed at the individual credential: `POST /credentials/{credential_id}`. The path is what separates it from creation. The response holds the updated credential.

**Removal.** `DELETE /credentials/{credential_id}` deletes the credential and reports its ID in a field named `bundle_credential_id`. Some SDKs spell that field their own way: `bundleCredentialId` in Java, `bundleCredentialID` in PHP, and `BundleCredentialID` in C# and Go.